An engineering director is deciding whether to roll out Anthropic's Engineering plugin, published in the anthropics/knowledge-work-plugins repository. His teams use a different mix of products from the ones the plugin comes set up with, and he worries that adopting it would mean switching vendors.

The plugin's CONNECTORS.md file answers this by calling plugins "tool-agnostic". Workflows are written in terms of categories such as source control, CI/CD and monitoring, rather than specific products. The file `.mcp.json` does pre-configure particular MCP servers, the connectors that link the plugin to outside tools, but according to CONNECTORS.md any MCP server in the same category works.

In practice, the director checks each of his teams' tools against its category. Datadog is the monitoring server that comes included, yet a different monitoring product with an MCP server can fill the same role.